When an admin controls plugins and hasn't released the marketing skills yet, a Claude Cowork user can still repurpose a webinar into blog and social drafts, because that prompt needs no plugin. Where installing is possible, a plain description of the job is enough to trigger the matching skill, whether the job is writing content, planning a campaign, analyzing performance, maintaining brand voice, tracking competitors, or reporting results. Those skills come packaged together as the Marketing plugin.